**Additional settings and Add label on the Create key page**

**Additional settings** on the Google Cloud console's **Create key** page leads to **Add label**, where a key for Claude's customer-managed encryption keys (CMEK) gets its organization label. **Key 1** is `anthropic-org-<ORGANIZATION_UUID>`, using the lowercase Anthropic organization ID, and **Value 1** is `true`. The label is entered before clicking **Create**. Earlier on the page, the key receives a name, HSM as its protection level, Generated key as its material, Symmetric encrypt/decrypt as its purpose and Google symmetric key as its algorithm. The page is reached by opening or creating a key ring on the Key management page.